Amazon Bedrock identifies Claude Opus 5 with prefixed model IDs, and there are two of them:

| Platform | Model ID |
| :-- | :-- |
| Amazon Bedrock | `anthropic.claude-opus-5` |
| Amazon Bedrock (bedrock-runtime) | `global.anthropic.claude-opus-5` |

The plain ID `claude-opus-5`, which the Claude API uses, is not the ID for either Bedrock option. The two Bedrock forms differ only in the leading `global.`, which belongs to the bedrock-runtime ID. Claude Opus 5 is a legacy model that is still available on both.